Incomplete period comparison is the `/validate-data` skill's name for comparing a partial period to a full period. The skill, in the data plugin of Anthropic's knowledge-work-plugins repository, illustrates it with "January revenue is $500K vs. December's $800K" when January isn't over yet, and with "This week's signups are down" when checked on Wednesday against a full prior week. It advises always filtering to complete periods, or else comparing the same day of the month or the same number of days.